`components`, `content_scan` and `reach` describe a plugin's contents in the Claude Enterprise Plugins API, while `owner`, `marketplace_id`, `created_by`, `organization_installation_preference` and `organization_installation_preference_inherited` describe ownership and access. An excerpt of the contents fields:

```json
{
  "content_scan": { "status": "completed", "assessment": "pass", "reason": null },
  "components": [
    {
      "type": "skill",
      "name": "account-research",
      "description": "Researches a customer account before a call."
    },
    { "type": "mcp_server", "name": "crm", "description": null }
  ],
  "reach": "remote"
}
```

Every component entry has `type`, `name` and `description`, and the last of these can be null, as the `crm` MCP server shows.